**I edit interview clips for a living. I assumed the AI Producer by OpusClip connector only has tools for captions, with nothing for audio, B-roll or framing. True?**

No, the tool list is wider than captions. On its Claude marketplace page, AI Producer by OpusClip, a connector for editing videos with AI, does list `build_captions`, but it also lists these:

- `enhance_voice`
- `find_broll`
- `frame_speaker`
- `get_transcript`
- `get_editing_preset`

The names refer to voice, B-roll (supplementary footage cut in alongside the main shot), speaker framing, transcripts and editing presets. The marketplace page gives the tool names only, without parameters or a description of each tool.